**`EnumOf` and `UnionOf` look alike to me**

*Both take a bracketed list in the Claude Ruby SDK. How do I decide between them for a structured outputs field?*

Look at what you are listing. `Anthropic::EnumOf[:a, :b]` lists values, so it suits a field that must be one of a fixed set. `Anthropic::UnionOf[T1, T2]` lists types, so it suits a field that may hold one of several types. A union is mapped to `anyOf` in the JSON schema.

```ruby
class Shipment < Anthropic::BaseModel
  required :carrier_mode, Anthropic::EnumOf[:air, :sea, :road]
  required :weight, Anthropic::UnionOf[Float, String]
end
```

Here `carrier_mode` is limited to three named choices. The `weight` field is limited by type instead, and accepts either a float or a string. Both helpers go in the type position of a `required` or `optional` declaration on an `Anthropic::BaseModel` subclass.